**Q: We're building our first system with several LLM agents. My understanding is that one lead agent handing work to helpers is the sensible place to begin. Correct?**

Yes, that matches Anthropic's advice. Its article "Building multi-agent systems: When and how to use them" (January 23, 2026) calls this the orchestrator-subagent pattern: a hierarchical model where a lead agent spawns and manages specialized subagents for specific subtasks. Anthropic describes it as a straightforward coordination model and a good starting point for teams new to multi-agent systems, and the article focuses on it. Other coordination patterns exist, and the article names agent swarms, capability-based systems and message bus architectures among them. Anthropic covers five patterns in a separate piece, "Multi-agent coordination patterns: Five approaches and when to use them."